A decision that rests entirely on the cost weighting and a decision that rests on manufacturability call for different conversations, even when both currently point to the same option. Often a single criterion determines a trade study's result while others can shift widely with no effect. For that reason, the trade-study-report skill of the Claude for Manufacturing plugin has Claude state by name which criterion the outcome hinges on.